`Verified` columns and a `_schema` sheet are two features of the spreadsheet that the `/tabular-review` skill in Anthropic's corporate-legal plugin produces. There is one `Verified` column per data column, blank by default, and the reviewer marks it. The skill calls this the verify/flag pattern that makes the table auditable, since the deal team can see at a glance what a human has actually checked. The `_schema` sheet holds the column definitions, so the file is self-documenting.